**Q: I'm writing a parser for the Claude Compliance API's user_preferences response. What shape should I expect?**

The beta endpoint `GET /v1/compliance/organizations/{org_uuid}/user_preferences` (Enterprise organizations only) returns three top-level fields:

```json
{
  "data": [
    {
      "conversation_preferences": "Always answer in British English.",
      "cowork_global_instructions": "Prefer short status updates.",
      "user": {
        "id": "user_01WxYzAbCdEfGhJkMnPqRsTu",
        "email_address": "jane.doe@example.com"
      }
    }
  ],
  "has_more": true,
  "next_page": "cGFnZV90b2tlbl9leGFtcGxlXzE3MzQ1Njc4OTA="
}
```

Each `data` item holds the two preference fields, each a string or `null`, and a `user` object with the member's `id` and current `email_address`. The boolean `has_more` says whether there is a further page to request. `next_page` is the token to send as `page` in the next request, and it is `null` on the last page.